**Worked example: pricing one Claude Opus 5.5 request in Python**

A Claude API response reports five token counts in `usage`, each billed differently. This Python SDK code applies the list prices of Claude Opus 5.5, per million tokens.

```python
INPUT_PER_MTOK = 4.00
CACHE_READ_PER_MTOK = 0.20
OUTPUT_PER_MTOK = 20.00

client = anthropic.Anthropic()
response = client.messages.create(
    model="claude-opus-5-5",
    max_tokens=1024,
    messages=[{"role": "user", "content": "Hello, Claude"}],
)
usage = response.usage
cache_writes = usage.cache_creation
writes_1h = cache_writes.ephemeral_1h_input_tokens if cache_writes else 0
writes_5m = cache_writes.ephemeral_5m_input_tokens if cache_writes else 0
cost = (
    usage.input_tokens * INPUT_PER_MTOK
    + writes_1h * INPUT_PER_MTOK * 2.0
    + writes_5m * INPUT_PER_MTOK * 1.25
    + (usage.cache_read_input_tokens or 0) * CACHE_READ_PER_MTOK
    + usage.output_tokens * OUTPUT_PER_MTOK
) / 1_000_000
print(f"Request cost: ${cost:.6f}")
```

Suppose a different request with prompt caching returns these illustrative counts:

| Count | Tokens | Rate per million | Cost |
| --- | --- | --- | --- |
| Uncached input | 2,000 | $4.00 | $0.008 |
| 1-hour cache writes | 10,000 | $8.00 (2x input) | $0.080 |
| 5-minute cache writes | 4,000 | $5.00 (1.25x input) | $0.020 |
| Cache reads | 50,000 | $0.20 | $0.010 |
| Output | 1,500 | $20.00 | $0.030 |

The request costs $0.148. A task's price is the sum over all of its requests, and the Usage and Cost Analytics API reports the aggregate.

For another model, change all three constants. The $0.20 figure is 0.05x the input price on Claude Opus 5.5, and that multiplier differs by model. Two cases need further care. Claude Haiku 5.5 follows long context pricing, so choose rates by each request's prompt length, with cache reads and writes included in that length. A response whose `usage.speed` is `"fast"` is priced at the fast mode rates.

The counts also work as a health check. Cache reads should make up most input tokens in an agent loop, and here they are 50,000 against 16,000 uncached or written tokens.